# How to save a Claude Code dynamic workflow as a command

When Claude writes a dynamic workflow (a JavaScript script that coordinates many subagents) for a job you'll repeat, such as a review of every branch, you can keep the script so that the same orchestration runs each time. Dynamic workflows need a paid plan, Anthropic API access, Amazon Bedrock, Google Cloud's Agent Platform, or Microsoft Foundry. Pro users switch them on in `/config`.

1. Run `/workflows` and select the run worth keeping.
2. Press `s` to open the save dialog.
3. Press Tab to switch between the two locations:
   * `.claude/workflows/` in the project, which everyone who clones the repo receives.
   * `~/.claude/workflows/` in your home directory, which works in all of your projects and which only you can see. If `CLAUDE_CONFIG_DIR` is set, this becomes the `workflows/` directory under that path. The dialog displays the resolved path.
4. Press Enter.

In future sessions the workflow runs as `/<name>`, whichever location you picked. Should a project workflow and a personal workflow have the same name, Claude Code runs the project version.

## If the save shows an error

Claude Code looks for symlinks before it writes and won't write through one. The check differs by location:

| Location | Save is refused when |
| :- | :- |
| Project | `.claude`, `.claude/workflows`, or the target file is a symlink |
| Personal | The target file itself is a symlink |

The personal rule is narrower, so a `~/.claude` directory that a dotfiles tool manages still accepts saves.